A training coordinator at a consulting firm needs to know whether the engineers she enrolls will be tested along the way, and whether the course has any marker of completion. She has been writing her own check-up questions after each study session.

The Claude Academy course "Claude with Google Cloud's Vertex AI" already includes this testing. It has 9 quizzes in total. Eight of them come at the end of the topic sections, one per section, on accessing Claude with the API, prompt evaluation, prompt engineering techniques, tool use with Claude, Retrieval Augmented Generation, features of Claude, Model Context Protocol, and agents and workflows. The ninth is the final assessment quiz. The course also lists a completion badge after the final assessment.